`mount_path` is an optional field on a file resource in Claude Managed Agents (beta) that sets where the file lands in the session's sandbox. Java and PHP spell it `mountPath`, while C# and Go use `MountPath`. A file can be mounted without it, but the uploaded file should carry a descriptive name so that the agent can tell what it is. This Python entry omits the field:

```python
resources = [{"type": "file", "file_id": file.id}]
```